`cache_control` at the top level of a request is a fixed field of a message thread, so it goes on every request, create and continue alike. Message threads are a beta of the Claude Messages API (header `message-threads-2026-08-12`) that store the conversation on the server; they don't cache anything by themselves. With the top-level field present, the API applies it to the last cacheable block of each request's `messages`, which caches each turn. Caching starts only once the full conversation, counted together with `system` and `tools`, reaches the minimum cacheable length.